Developers who once used `temperature` to vary generated designs can get variety from a prompt that puts a choice ahead of the build:

```text
Before building, propose 4 distinct visual directions tailored to this brief (each as: bg hex / accent hex / typeface — one-line rationale). Ask the user to pick one, then implement only that direction.
```

The user selects the look, and separate runs yield directions that differ in meaningful ways. Asking for options first is a reliable method for moving Claude Opus 4.8 off its default house style.